A company that wants Claude to use its colors, fonts and logo rules consistently can write those rules into a custom skill. Anthropic's sample for the fictional Acme Corp shows the layout. Its skill.md body gives an overview, the official colors, typography, logo usage, a pointer to a folder of logo files and fonts, and a list of covered outputs: PowerPoint presentations, Word documents for external sharing, marketing materials and client reports. Ahead of the body sits the description "Apply Acme Corp brand guidelines to all presentations and documents." The sample skill's name is Brand Guidelines. Using skills in Claude requires code execution to be enabled.